A customer-support triage service is moving from a static Claude API key to short-lived tokens obtained with its identity provider's JWT. The developer added the new variables, but the service kept using the old key. Her next idea is to set the key variable to an empty string.

The new method is Workload Identity Federation (WIF), and in the Anthropic SDK it ranks below key variables. `ANTHROPIC_API_KEY` and `ANTHROPIC_AUTH_TOKEN` sit second in the credential precedence order, while the federation variables sit fourth, so either one overrides federation entirely.

Blanking is not a reliable fix, because a variable set to an empty string can still occupy its slot in the precedence chain. Both variables should be removed from the environment:

```bash
unset ANTHROPIC_API_KEY
unset ANTHROPIC_AUTH_TOKEN
```

Any other unused credential variable should also be unset rather than left empty.